**Decision guide: which agent view action fits the situation in Claude Code**

Agent view, introduced by Anthropic on May 11, 2026, lists a user's Claude Code sessions in one place in the CLI. The cases below match common situations to the action that handles them.

**You have a session open and want it tracked in agent view.** Use `/bg`. It takes any existing session and adds it to the view.

**You have a new task and no need to watch it start.** Launch it in the background, which creates a fresh session without using the foreground at all:

```
claude --bg [task]
```

**A session is paused on a decision.** Select it to peek, meaning to preview its last turn, and reply inline. It resumes from there, and you have not left agent view.

**You want to know when a recurring job runs again.** Check the list. Looping jobs display their next run time in it. Anthropic named PR babysitters and dashboard updaters as examples of the long-running agents that early users managed this way.

**You want to find out which sessions produced a pull request.** Scan the status indicators on the rows, and read the title that peek shows. Anthropic says the two together make such sessions easy to spot.